**Two documents, one marker**

An app that sends a returns policy and a warranty with each question doesn't need to mark them separately. The Claude API caches everything from the start of the request through the marked block, so marking the final document covers the earlier one too. The Python below keeps the changing question last:

```python
messages = [{"role": "user", "content": [
    {"type": "document",
     "source": {"type": "text", "media_type": "text/plain",
                "data": POLICY}},
    {"type": "document",
     "source": {"type": "text", "media_type": "text/plain",
                "data": WARRANTY},
     "cache_control": {"type": "ephemeral"}},  # cache up to here
    {"type": "text", "text": "Can I return opened headphones?"},
]}]
```

This is prompt caching applied to `document` blocks through `cache_control`.